A genealogy site converts transcribed census pages into family records using structured outputs, the Claude API feature that shapes a reply to a JSON schema. After the developer moves from Claude Sonnet 5.5 to Claude Sonnet 5.6, an occasional response lands in the "unknown reason" branch of the code that checks why generation stopped.

The unfamiliar value is `schema_enforcement_failed`. Claude Sonnet 5.6 can give this stop reason when a response doesn't match the schema, which is rare. It covers both structured outputs and strict tool use. The old code had no branch for it because Claude Sonnet 5.5 never returns it, and neither do Claude Sonnet 5, Sonnet 4.6, Sonnet 4.5, Sonnet 4, Haiku 5.5 or Haiku 4.5.

The site should add a branch that discards such a response and retries a limited number of times. A deployment on Amazon Bedrock sees the mismatch differently: Bedrock returns an error in place of the stop reason.